Handling PHI (protected health information) raises a question for users of Claude in Microsoft Foundry: is legacy zero data retention (Legacy ZDR) required, perhaps together with something else? It is not required. A single arrangement serves this purpose, though it leaves some things out, including Claude Code sessions run through Foundry, so review what it doesn't cover before sending PHI. That arrangement is Anthropic's HIPAA readiness.